**Claude Science network settings: after you change them**

Network settings from the Claude Science desktop app, which has closed, don't apply in Claude by themselves. Once you or an Owner change the settings in Claude so that Claude Science (beta) can reach a website or database, ask Claude again. If Claude still can't reach the site, wait a few minutes and then start a new chat.